**`list_tabs`, `new_tab`, `switch_tab` and `close_tab`**

`list_tabs`, `new_tab`, `switch_tab` and `close_tab` are tab management actions in the browser toolset of the Claude platform's beta Messages API. `list_tabs` lists all open tabs with each tab's tab_id, title and URL. `new_tab` opens a new empty tab and returns its tab_id. `switch_tab` makes a given tab the active one, and `close_tab` closes the tab with the given tab_id.